Jonas, a student building a mail sorter for his university rowing club, keeps changing a label name and testing again. He assumes that the running app cannot notice an edit to his rule file.

With the email-agent demo from anthropics/claude-agent-sdk-demos, a Claude Agent SDK demo, it does notice. His rule is a listener, a TypeScript file that exports a `handler` function and responds to email events. Listeners hot-reload, meaning that they reload on file changes during development.

Suppose his listener contains this line:

```typescript
await context.addLabel(email.messageId, "Regatta");
```

If Jonas changes the label to `"Races"` and saves the file while developing, the listener reloads with the new code. The same applies to the demo's own example at `agent/custom_scripts/listeners/finance-email-labeler.ts`. The demo describes hot-reload as behavior during development.